**I figured delegation is basically free, so I plan to have my Claude Managed Agents coordinator hand off everything, even one-line edits. Any downside?**

Yes, delegation has a price every time. In a Managed Agents (beta) multiagent session, the coordinator is the agent that farms work out to subagents, and each handoff costs a round-trip plus a re-briefing. The subagent works in a separate thread without the coordinator's conversation, so the task has to be explained from scratch, and the result then has to travel back as a report. That overhead makes a small, single-step task a poor fit for multiagent. Let the coordinator do the one-line edit itself, and use its `system` prompt to spell out which jobs are too small to be worth delegating.